**Q: How do I get my old Skilljar course progress into Claude Academy?**

Start by signing in to Claude Academy with a Claude account that uses the same email address you used on anthropic.skilljar.com, Anthropic's old course site. If you don't have a Claude account with that email, you can create a free one for this purpose.

Once signed in, run the import from either of two places: the "Import your Skilljar progress" banner on the Your learning page, or the same option in Settings. Do it before anthropic.skilljar.com closes in early December, and save any certificate PDFs you want from the old site before then too.